**I maintain a wrapper library that supports several Claude generations. When must it opt in to the context-window stop reason, and what's the exact string?**

The dividing line is Claude 4.5. On Claude 4.5 and later models, the Claude Messages API can return `stop_reason: "model_context_window_exceeded"` with no beta header. On models earlier than Claude 4.5, your wrapper has to add this beta header to enable the value:

`model-context-window-exceeded-2025-08-26`

The stop reason tells callers that generation ended because the model's context window was full. Once the header rule is in place, the handling code can be shared across generations: treat the response as valid but truncated.